Within a `model` object sent to `POST /v1/agents/{id}` in Claude Managed Agents, `effort` (the agent's effort level) is the only field that escapes plain replacement. What an omitted `effort` does depends on the model `id`. With the same `id`, the stored level stays. With a different `id`, the level resets to the new model's default. For an agent stored as `{"id": "claude-opus-5-6", "effort": "high"}`, this update keeps `high`:

```json
{"model": {"id": "claude-opus-5-6"}}
```